Halfway through building a wiki from his documents, a graduate student hits the interrupt button in Jupyter by mistake and wonders whether the agents are still running and whether the work so far is lost. The knowledge-wiki quickstart in anthropics/claude-quickstarts plans for this case. If the kernel is interrupted during the "Run the build" cell, the cell's `finally` block asks the agent to stop the run and waits for it to end. It then saves the run records and archives the Managed Agents session. The wiki itself lives in a memory store as plain markdown, and that store keeps whatever was written before the interruption. He should still read the cell's output: if it prints that a session was not archived, he has to archive it by hand.